Halfway through reviewing a supplier agreement, a purchasing officer asks Claude to jump to another page and add more notes. She is watching one window and expects the changes to appear there. The view-pdf skill in Anthropic's pdf-viewer plugin protects that expectation with a rule: call `display_pdf` once per document. That tool opens the PDF in the interactive viewer and returns a `viewUUID`, an identifier that Claude is told to pass to every `interact` call. Calling `display_pdf` again creates a separate viewer, and `interact` calls made with the new UUID won't reach the one the user is looking at. So the skill has Claude keep the original `viewUUID` and use `interact` for her follow-ups, with the `navigate` action to change pages and `add_annotations` for the notes.